A marketer tells the help desk that he sent an export of a Claude artifact to another application and nothing showed up there. The technician wants to establish how far the file got.

`GET /v1/compliance/activities` in the Compliance API gives part of the answer. One `claude_artifact_sent_to_partner` activity is recorded per "Send to …" send to a partner, a third-party application in Claude's connector directory. It sits in the artifact owner's organization, with the sending member as `actor`, so the technician looks in that organization's feed.

A matching entry shows that the exported file was made available over a temporary link. It does not show delivery: the activity is recorded whether or not the partner then retrieved the file, and the partner's own import is not part of the record. The file's name and contents are not recorded, so the technician matches on `actor` and `claude_artifact_id` instead.